**Q: We claim Managed Agents work with an SDK poller. Is an environment variable the only way to hand the session's secret to the worker?**

There are two ways. With the Claude Managed Agents (beta) poller, which is `work.poller()` in Python, `new WorkPoller()` in TypeScript and `environments.NewWorkPoller()` in Go, every claimed work item exposes the session credential in its `secret` field (`Secret` in Go). You can set that value as `ANTHROPIC_WORK_SECRET` in the environment of the sandbox you launch, or pass it as an argument to the worker's handler method:

| SDK | Method | Argument |
| --- | --- | --- |
| Python | `handle_item()` | `work_secret` |
| TypeScript | `handleItem()` | `workSecret` |
| Go | `HandleItem()` | `WorkSecret` |

Either route gets the secret to the worker, which authenticates with it.